An auction house built its lot-valuation helper on Claude Sonnet 4.5, with a function that fetches past sale prices. A new engineer is asked two things: where can this model still be used, and how many fixed tokens does function calling add?

Claude Sonnet 4.5 is retired, except on Amazon Bedrock (bedrock-runtime). Keeping the helper on this model means running it there.

For the token question, the relevant piece is the tool use system prompt, which the API includes automatically when a request provides at least one tool. On Claude Sonnet 4.5 it is 496 tokens with `tool_choice` set to `auto` or `none`, and 588 tokens with `any` or `tool`. Those figures sit on top of the sale-price tool's definition, its `tool_use` and `tool_result` blocks, and the normal input and output tokens.